The MCP Server Evaluation Guide, a file in Anthropic's mcp-builder skill (anthropics/skills repository), warns authors not to let the MCP server restrict the kinds of questions they create. It asks for challenging and complex questions and accepts that some may not be solvable with the available MCP server tools. Questions may require specific output formats, such as datetime vs. epoch time or JSON vs. Markdown, and they may take dozens of tool calls to complete.